The Messages API and tool use patterns of Claude Opus 5 also apply to Claude Fable 5.2 (`claude-fable-5-2`). Along with them, the newer model inherits:

- a context window of 1M tokens
- a maximum output of 128k tokens
- support for mid-conversation system messages

Limits come along as well. The restrictions that Claude Opus 5 places on prefill and on sampling parameters remain in force on Claude Fable 5.2.